# Worked Example: Planning a Product Launch with Anthropic's Marketing Plugin

A team preparing a launch can begin with `/campaign-plan`, the slash command in Anthropic's Marketing plugin that generates a full campaign brief with objectives, channels, content calendar and success metrics. The plugin's README shows a request with four inputs: goal, audience, timeline and budget range.

```
> /campaign-plan
Goal: Drive 500 signups for our new product launch
Audience: Technical decision-makers at enterprise companies
Timeline: 6 weeks
Budget range: $20,000-$30,000
```

The brief that the README describes for this request covers objectives, audience segmentation, key messages, channel strategy, a week-by-week content calendar and KPIs (key performance indicators) to track.

Suppose the team decides that email and search both matter to the launch. Two further commands apply. With `/email-sequence`, the team can design and draft multi-email sequences for nurture flows, onboarding, drip campaigns and more. With `/seo-audit`, it can run a comprehensive search engine optimization audit made up of keyword research, on-page analysis, content gaps, technical checks and competitor comparison.

Several of the plugin's MCP servers, its integrations with outside tools, suit this kind of project. Notion gives access to briefs, style guides and campaign documents. Klaviyo is for drafting and reviewing email marketing sequences and campaigns. For visuals, Figma gives access to design files and brand assets, while Canva is for creating and editing design assets. Slack is where the team can share drafts, reports and briefs.